**Oversized screenshots in long browsing sessions**

As Claude browses, screenshots and `zoom` images from earlier results accumulate in the request. Past 20 images, a stricter limit applies to each one. The model's image size limits also have to be met. Going over either returns `invalid_request_error`, since the Claude API performs no downscaling on toolset images. Your application has to resize each screenshot before placing it in an `image` block of a result for the browser use tool, `browser_toolset_20260801`.